During a code review at an automotive supplier, someone notices that the chat sync sends a handful of employee IDs together with a "changed since" date. The job watches a small group of custodians, the people named in a legal hold, for new claude.ai activity.

On the Compliance API chat list (Claude Enterprise organizations only), combining `user_ids[]` with any `updated_at.*` bound is deprecated, with rejection by a 400 error after September 22, 2026. The replacement is the organization-wide walk without `user_ids[]`:

```bash
curl --fail-with-body -sS -G \
  "https://api.anthropic.com/v1/compliance/apps/chats" \
  -H "x-api-key: $ANTHROPIC_COMPLIANCE_ACCESS_KEY" \
  -H "anthropic-version: 2026-10-21" \
  --data-urlencode "order_by=updated_at" \
  --data-urlencode "updated_at.gte=2025-06-01T00:00:00Z" \
  --data-urlencode "limit=100"
```

The job then selects the custodians' chats from the results. Each chat carries a `user` object whose `id` can be compared with the custodian list. The user-filtered listing remains the right choice for exports ordered by `created_at`.